**No file fetching while cataloging MCP skills**

When a host application starts up, or when its server connections change, it can catalog every available skill without downloading any skill file from a server. Each entry returned by `skills/list` carries a `frontmatter` field with all the data the catalog needs, so fetching `SKILL.md` or a supporting file at this point is forbidden (MUST NOT). The catalog merges local skill directories with listings from connected servers declaring `io.modelcontextprotocol/skills`. SEP-2640, the Model Context Protocol (MCP) Skills Extension created 2026-04-23, describes this single internal skill registry in its illustrative host sketch.